Anyone running their own self-hosted instance of Firecrawl can use it from Claude Code by configuring a custom API endpoint. This option is stated in the Claude plugin marketplace listing for the integration that scrapes pages, crawls websites, maps site structures and searches the web, which is the Firecrawl plugin.